**Migration checklist: updating per-request token estimates after a model change**

Switching Claude models changes two fixed token amounts in a Claude API agent that uses the bash tool. Update both in any cost estimator.

**1. The tool use system prompt.** The API adds this prompt to enable tool use. With at least one tool provided, look up the old and new model. The first number is for `tool_choice` `auto` or `none`, and the second is for `any` or `tool`.

- Claude Opus 4.1, Opus 4 and Sonnet 4: 313 / 315
- Claude Opus 4.5, Sonnet 4.5 and Haiku 4.5: 496 / 588
- Claude Opus 4.6 and Sonnet 4.6: 497 / 589
- Claude Opus 4.7: 675 / 804
- Claude Opus 4.8: 290 / 410
- Claude Sonnet 5: 354 / 474
- Claude Opus 5 and Haiku 5.5: 286 / 406
- Claude Opus 5.5 and Sonnet 5.5: 286 for `auto` or `none`
- Claude Opus 5.6 and Sonnet 5.6: 285 for `auto` or `none`

Claude Opus 4.1, Opus 4, Sonnet 4 and Sonnet 4.5 are retired except on certain cloud platforms.

**2. The bash tool definition.** It costs 244 input tokens on Claude 4.6 and earlier models, and 325 on Claude 4.7 and later models and Claude Mythos Preview. This amount comes on top of the system prompt.

**3. Check the net effect.** Moving from Claude Sonnet 4.6 to Claude Sonnet 5.6 with `auto` shrinks the system prompt by 212 tokens and grows the bash definition by 81, a net drop of 131 tokens per request.

**4. Keep a variable allowance.** Command output on stdout and stderr, error messages and large file contents consume tokens beyond these fixed amounts.